The draft firewall change at a freight-rail planning tool lets Anthropic's accounts into Cloud Storage only from the office network. A developer is reviewing it ahead of connecting a bucket for customer-owned storage, the Enterprise Frontier Safeguards (EFS, in beta) feature that keeps a Claude workspace's Sealed Safety Data in your own cloud account.

The draft is too narrow. When a VPC Service Controls perimeter covers the bucket's Google Cloud project, the setup needs an ingress rule with three properties: it names Anthropic's accounts, it admits them from any source, and it opens `storage.googleapis.com` to them. The source restriction therefore has to go.

Two other controls deserve a look in the same review. IP filtering must not reach Anthropic's accounts, and neither may an IAM deny policy. If either exists, the developer confirms that those accounts fall outside it.